**Help-desk reply: "My colleague shared a plugin with me, but I can't use it"**

*Internal note to the administrator handling the ticket in a Claude Enterprise organization.*

Start by checking whether the share exists. A share is the owner's grant on a member-owned plugin, and the Plugins API lists shares at `GET /v1/organizations/plugins/{plugin_id}/shares` for an Enterprise Admin API key with `read:plugins`. A response looks like this:

```json
{
  "data": [
    {
      "type": "plugin_share",
      "plugin_id": "plugin_01Mr2wP7sU3aJ8vX5cY6nS9t",
      "target": { "type": "organization_member", "user_id": "user_01WCz9BvGLdMYRUMmcAxMWvW" },
      "granted_at": "2026-08-20T15:12:00Z"
    }
  ],
  "next_page": null
}
```

Look for the requester's `user_id` in an `organization_member` target, an `rbac_group` target for one of their groups, or an `organization` target, which covers all members. The `target_type` filter narrows the list to one kind.

Then read the result:

- *A matching share is listed.* Check in claude.ai that this kind of sharing is turned on for the organization. While it is off, the share gives no access.
- *The list is empty.* The owner has not shared the plugin, provided `next_page` is `null`. Otherwise keep paging; a Python SDK loop over `client.organization.plugins.shares.list(plugin_id)` does so automatically.
- *The call returns `404`.* An organization-owned plugin produces this, because it has no shares.

The newest entries come first by `granted_at`. A date later than the colleague remembers may reflect an edit, since the field shows the time of the owner's latest change in claude.ai.

You cannot add or alter a share through this API, so a missing share goes back to the owner.